**Can I get short labels and severity ratings on review findings?**

*I'm building a compact dashboard on top of the TypeScript Agent SDK, and the full `summary` text from `ReportFindings` is too long for my table rows. I'd also like to group and color the rows. Is there anything for that?*

A finding in Claude Code's `ReportFindings` code-review tool can carry three optional fields that fit, each with its own minimum version:

```typescript
short_summary?: string;
category?: string;
severity?: "important" | "pre_existing" | "nit";
```

- `short_summary` is a compressed label of at most 60 characters for compact display. It needs Claude Code v2.1.212 or later.
- `category` is a short kebab-case slug of the finding type, such as `correctness` or `test-coverage`. It needs v2.1.199 or later.
- `severity` rates the finding. It needs v2.1.328 or later.

Any of them can be missing from a given finding.